**I've subscribed to Voyage on AWS Marketplace, but I'm new to this and don't know how to get the model running. Is there a ready-made starting point?**

There is a provided notebook for this step. For deploying a Voyage AI model package, the Claude Cookbooks embeddings guide recommends continuing with `deploy_voyage_code_2_sagemaker.ipynb`, which lives in the `notebooks` folder of the voyage-ai/voyageai-aws GitHub repository. The recommended place to run it is SageMaker Studio. You create a JupyterLab space, upload the notebook into it, and continue from there. Deployment is the second of the guide's two AWS steps. It follows the subscription step, in which you copy the model package ARN for your selected region.